# Design note: file deletion under three Agent SDK permission modes

**Context.** An agent built on the Claude Agent SDK may run `rm` or `rmdir`. Claude Code recognizes some targets as critical paths, as in `rm -rf ~`, and treats their removal separately. This note records how three permission modes handle the case. `canUseTool` is the application's callback for calls that still need approval.

**`acceptEdits`.** `rm` and `rmdir` are on the auto-approved list with `mkdir`, `touch`, `mv`, `cp`, and `sed`, next to edits through Edit, Write, and NotebookEdit. Approval holds only inside the working directory or a directory added through `add_dirs` (Python) or `additionalDirectories` (TypeScript). Removing a recognized critical path isn't auto-approved. Neither is work outside that scope, a write to a protected path, or `touch` with, for example, an option, a glob, or a `timeout 5` or `LANG=C` prefix.

**`dontAsk`.** Most calls that match an allow rule or that a `PreToolUse` hook approves still run, as do calls needing no approval in `default` mode, such as file reads inside the working directories. A hook's `allow` doesn't extend to a recognized critical-path removal. It also doesn't cover an `always_ask` tool call or a file-reading tool's read from a network path.

**`bypassPermissions`.** Recognized critical-path removals fall through to `canUseTool`. Two exceptions matter here. The critical-path removal prompt can be turned off, and under the sandbox's auto-allow mode some critical-path removals in inline scripts run without reaching the callback.

**Known limit.** The check that recognizes critical-path removals can miss some commands, so the handling described above covers recognized removals only.